**Getting a Zoom video onto the page**

Displaying video in a Zoom Video SDK for Web app involves starting the camera, obtaining a VideoPlayer element, and adding that element to a container with `appendChild`. The element is the return value of `stream.attachVideo()`. Code should not use `renderVideo()` for this, since the Zoom plugin's Video SDK Web reference (anthropics/knowledge-work-plugins) marks it as deprecated and points to `attachVideo()` instead.

```javascript
await stream.startVideo();
const videoElement = await stream.attachVideo(userId, VideoQuality.Video_360P);
document.getElementById('video-container').appendChild(videoElement);
```